**Q: A teammate told me the Claude Help Center has an FAQ about Anthropic's Connectors Directory. I found the article, but there aren't any questions or answers on it. Was the FAQ taken down?**

No, it was relocated. The Anthropic Connectors Directory FAQ has moved from the Claude Help Center to the Claude developer docs, so the developer docs are the place to read it now. Your teammate's pointer is out of date. The Help Center article you found holds a short notice about the move and two links, labeled "View the FAQ" and "Partnership FAQ". Follow "View the FAQ" to reach the Connectors Directory FAQ in the Claude developer docs.